Priyanka maintains a nightly script that tidies the labels on every container of agent memories her team keeps in Claude Managed Agents on Amazon Bedrock. Most calls succeed, but the same handful come back with HTTP status 400 each night, even though their request bodies match the ones that work.

One thing to check is whether those memory stores are archived. The beta Update a Memory Store endpoint on Amazon Bedrock identifies its target through the `memory_store_id` path parameter, a string of the form `memstore_...`:

```
POST /anthropic/v1/memory_stores/memstore_01Wf3kQ8tZxB2mVr7HcJ4aNd
```

When that ID belongs to an archived store, the request fails with status 400. If archiving is the cause, Priyanka can drop those IDs from the script's list so that it updates only stores that are not archived.